The cold-start-interview skill in the corporate-legal plugin of Anthropic's claude-for-legal repository tells Claude not to write generic placeholders into the practice profile, the config file built from the setup interview. When a user gives a vague answer such as "standard materiality thresholds", Claude is to ask what that means in numbers. The skill's stated reason is: "The practice profile is only useful if thresholds are actual thresholds."